Anthropic's approval of an AWS account is one of two conditions for opting that account in to zero data retention (ZDR) for end customers (your company's customers) on Amazon Bedrock. The other is that all traffic that isn't eligible has left the account. The approval concerns the AWS account only and isn't a ruling on your end customers. It can take a few minutes after you accept the terms. Contact your Anthropic account team if more than an hour goes by without it.